Elena runs a tutoring site where students send messages to an agent throughout a lesson. She has to feed those messages in as they come, and she has to shut everything down at once when a student closes the tab, with no process left running on her server.

Two methods of the `Query` object in the TypeScript Agent SDK cover this. `streamInput(stream)` takes an `AsyncIterable<SDKUserMessage>` and streams user messages to the session. The SDK closes the session's input when that stream ends, so Elena keeps her stream open for as long as the lesson lasts.

```typescript
// studentMessages is an AsyncIterable<SDKUserMessage>
const sending = q.streamInput(studentMessages);

// when the student closes the tab
q.close();
```

`close()` is the hard stop. It forcefully ends the query, terminates the underlying process and cleans up all resources.